Compliance API transcripts of local sessions, the sessions that users run on their own machines in products such as Claude Code and Cowork, are captured only as requests reach the Claude API. On-device activity that never gets to the API is missing from them. Two items are left out of all transcripts, for local and remote (cloud) sessions alike: thinking blocks and tool definitions.